OS patches with automatic reboots are scheduled tonight for the four machines that relay Claude's calls to a parking-garage operator's occupancy server. The on-call engineer planned to invalidate the shared secret now and distribute the replacement tomorrow.

That order is risky for an MCP tunnel (research preview on Claude Platform) run with Docker Compose without programmatic access. Clicking **Rotate token** on the tunnel detail page in the Claude Console invalidates the current tunnel token at once. Until a host has the new `TUNNEL_TOKEN`, any restart of its cloudflared container, whether from a crash or a reboot, leaves it unable to reconnect. Tonight's reboots would fall inside that window.

The engineer should click the button only when ready to visit all four hosts straight away, running this in each `mcp-tunnel/` directory:

```bash
export TUNNEL_TOKEN='eyJ...'   # the new token
docker compose up -d cloudflared
```